**Q: I think I hit a bug in the Anthropic Terraform provider, and I also have a general question about it. Where does each one go, and what should I write?**

They go to different places on GitHub. Report the bug by opening an issue on anthropics/terraform-provider-anthropic. The project's contributing guide asks a bug report to include five things: steps to reproduce the problem, the behavior you expected, the behavior you actually saw, details of your environment, and any relevant logs or error messages. Your general question belongs in a GitHub discussion, which is where the project directs questions.